**Too timid on Monday, too eager on Tuesday**

A wine cellar inventory app uses Claude Sonnet 5.5 for two jobs. Its coding agent sometimes halts with a task unfinished to check with the developer. Its in-app helper, given a loose request such as "do something with my collection," produces far more than anyone wanted. The developer suspects two separate bugs.

Both behaviors have one explanation: how far Claude Sonnet 5.5 goes on its own depends on the effort level and on the request. Effort is the main control for how much the model thinks. At lower effort, it sometimes checks in before a coding task is done. At higher effort, or when the request is open-ended, it can go beyond what was asked.

Two levers steer this. The developer can change the effort level for each job, and can add system prompt instructions that say when to keep going and when to stop.